No key-creation step follows enablement of the Compliance API on Claude Platform on AWS: neither an Admin API key nor a Compliance Access Key is made. AWS credentials are used to read the Activity Feed instead, and the principal making the call must be granted the IAM action named `ListComplianceActivities`.